A team already saving money on repeated context might wonder whether moving non-urgent Claude API work into batches cancels that saving. It does not. The reduction from prompt caching and the reduction from the Batch API can both apply, since Anthropic allows the two discounts to be combined. Claude Managed Agents sessions are different, as they have no batch mode and receive no Batch API discount.